Samuel, a QA lead, asked Claude Code to investigate a flaky test and let it run without a terminal attached. From a fresh terminal window he now wants a quick look at its progress, then perhaps to join the conversation, and to end it if it has gone off track.

Three shell commands manage a Claude Code background session without opening agent view (research preview). `claude logs <id|name>` prints the session's recent output, which suits the quick look. `claude attach <id|name>` attaches to the session in the current terminal, putting Samuel in the full conversation. `claude stop <id>` stops the session, and `claude kill` is accepted as another spelling.

```bash
claude logs <id>
claude attach <id>
claude stop <id>
```

The short ID is printed by `claude --bg` at start. Passing a name to `logs` or `attach` requires Claude Code v2.1.290 or later, and `stop` takes the ID.